**Q: I avoid ctrl+enter in Claude Code while a skill is running its shell command, because it kills the command. Still true?**

Not since Claude Code 2.1.286. In that release (September 30, 2026), the send-now key, ctrl+enter, was changed to move a skill's own shell command to the background instead of ending it. Your belief matches the earlier behavior, where the command was ended.

The release also improved send now in a subagent's view. Pressing ctrl+enter there moved the subagent's running command to the background, so that your message was read right away. In both cases the command goes to the background when you use the key. Run `claude --version` if you aren't sure that your install has the change.